**Watching the numbers versus changing the limits (Claude Platform on AWS)**

Consider an analyst who tracks token consumption, costs, and current rate limits each week on Claude Platform on AWS. Reading those figures in the Claude Console takes only the **Developer** role. Once the work includes setting a monthly spend limit on the organization or a workspace, or asking for higher rate limits, the person has to sign in under the role that covers every available page and setting, **Admin**.